Money is spent even when a grader crashes after Claude has already answered a test case. The API call finished and was billed, although no score came out of it. An honest cost figure for the eval has to include that attempt, along with every retry. The eval runner makes this countable by keeping two fields on the error row for any completed call: `model` and `usage`.